**Which stop reasons should block my tool executor?**

*Experienced with the Claude API, new to the Resumable Messages beta. My dispatcher executes any tool call it finds in a response. Where do I need a hard stop?*

Two stop reasons call for one when a response has no `available` resumption token.

With `refusal`, don't run the response's tool calls, even if they look complete and well formed.

With `schema_enforcement_failed`, which is rare, go a step further: discard the response, and don't run its tool calls either.

A dispatcher that fires on the mere presence of a tool call gets both cases wrong, so have it read `stop_reason` before it executes anything. The stop reason that leads to running client tools is `tool_use`.